A bakery-wholesale ordering bot's engineer is turning click-through setup notes into a script. One note says to pick the company's Amazon S3 bucket in a second dropdown so that case files arrive there too, and he needs the matching API field.

In Enterprise Frontier Safeguards (EFS, in beta), the Claude Console's **Safety Case and Transcript storage** setting is `inference_data_privacy.transcripts_storage` in the Admin API. Set it to type `external` with the same ID as `safeguards_storage`, the field behind **Sealed Safety Data storage**. Transcripts and Safety Cases then go to the customer-owned bucket together. Both fields can travel in one request, and a failed check on either stops the whole request. Not every bucket qualifies: on Claude Platform, role names starting with `anthropic-efs-<RoleDigest>-` mean it can receive them, while fixed names such as `anthropic-efs-ingest` mean it can't.